A front-end developer studying other people's plugins sees clickable follow-ups appear over the input box and then vanish once a new request begins. She wants to know which pieces of code make them show up and which make them go away.

In the next-steps plugin, part of the anthropics/claude-plugins-community repository, two hooks in `hooks/register.tsx` do this work. Drawing happens in the `ui.render` hook on `AbovePrompt`, which renders the suggestions as buttons above the input box. Hiding happens in the `turn.start` hook, which takes the suggestions away when a turn starts.

To trace how the buttons look, she reads the `ui.render` handler for `AbovePrompt`. To see why the old list does not linger during the next turn, she reads `turn.start`. Producing the suggestions is a separate job, done in `turn.complete`. The buttons draw only in the terminal.